**Court mode of `/legal-clinic:status`: who reads it, what's in it?**

The reader is a judge or clerk. In court mode, the `status` skill of the legal-clinic plugin in Anthropic's anthropics/claude-for-legal repository drafts a formal status report specific to what the court needs, often a report the court has ordered or a statement submitted in advance of a status conference. Its content has four parts: a brief procedural history, the current status of discovery, motions or settlement, the matters still outstanding, and proposed next steps or scheduling. The template sets these out as numbered items 1 through 4 under the heading STATUS REPORT.